Midway through a long Slack discussion about inventory numbers, Noor hears that her admin has just given Claude access to the company's Google Cloud data. She wants to use it right there, without moving the discussion elsewhere.

In Claude Tag, new threads pick up a Google Cloud connection on their own, in channels where the connection's bundle applies. A thread that was already running takes a nudge: Noor asks Claude to use Google Cloud. If Claude still can't, she sends this in that same thread:

```text
@Claude !restart
```

Claude then continues from a fresh session with the organization's current configuration. The connection works only in agent sessions such as a Slack channel, so trying it from a direct message with `@Claude` won't work.